**What is `/claude-api build-eval` for, and where does it fit when I'm speeding up Claude API calls?**

It builds an eval for a project that has none, so that you can test whether answer quality holds after a change. In latency work the eval is the gate for the word "win": until it shows that quality held, and a timing shows that the wait dropped, a change is only a proposal.

Plenty can happen before that gate. Profiling where the time goes, listing the options that fit, and drafting diffs all work without an eval. When `/claude-api latency-optimize` finds no eval, it says so once and offers `build-eval` once. If you accept, it carries on with building the eval in the same session.